**My understanding is that with vault environment variables in Claude Managed Agents, the agent can't actually see my API key, even though its CLI tools use it. Have I got that right?**

Yes. When a key is stored as an environment variable in a Claude Managed Agents vault, the agent never sees it, because the agent's sandbox holds only a placeholder. The real key is attached at the network boundary, and only on requests to domains that you have allowed. As Anthropic puts it, the key "only goes where you've approved." You set those allowed domains when you register the key with its environment variable name in the vault.